An operations lead, Felipe, wants Claude Code to handle a recurring repository chore on a schedule in the cloud, so that he can retire the calendar reminder he has been using. A forum answer tells him to set up a routine with `/routines`, while a teammate insists that the command is `/schedule`.

Both are pointing at the same feature. What Claude Code used to call routines are now called cloud scheduled tasks. The command is `/schedule`, and `/routines` is an alias for it, meaning a second name for the same command. Felipe can type either one:

```text
/schedule
```

```text
/routines
```

For his team's runbook he writes `/schedule` and the term "cloud scheduled tasks", because the current name is the one to use when searching the Claude Code docs.